Per-user attribution, sandboxing, and a shared library of approved skills are the controls under which an investment firm's developers and quants do their work in Claude Code. Use is also beginning to extend past those two groups, with support staff, operators, and analysts starting to take it up. Anthropic reports both points in its guide "The AI investment firm," under the use case of running Claude Code under the firm's controls.